`AnalyticsClaudeTagMetrics` is the object for Claude Tag in the Claude platform's organization Analytics API. It gives Claude Tag activity metrics for a single linked user on a given day. Like the API's per-user objects for Claude.ai, Claude Code and Cowork, it is scoped to one person and one day, but its definition specifies a linked user.